**Sidebar only lists a few chats since the redesign. Did the rest get deleted?**

Recents in Claude shows about a day's worth and nothing older.

**Answer:** They're still there. In Claude's new look (in beta on the web and Claude Desktop for Free, Pro, Max, and Ultra plans), Recents shows chats from the last day, or your most recent chats. Clicking "Show all" takes you to the rest in Library, the sidebar area where chats and artifacts are organized by day. If you would rather see a longer list in Recents itself, hover over Recents and click the filter icon. From there you can display the last week or choose "All chats."